`read:academy`, a scope (permission) that the primary owner can select for an Enterprise Admin API key, lets the key read Claude Academy enrollments through the Admin API. That read access includes members' email addresses, so selecting the scope gives the key those addresses along with the enrollments. An organization owner can't select it, because it isn't a Compliance API scope.